# Briefing: Microsoft Purview sensitivity labels in the Claude Compliance API (beta)

**What was announced.** A Claude changelog entry dated Dec 9, 2026 reported that eligible Claude Enterprise organizations can now get the Microsoft Purview sensitivity labels of uploaded files through the Compliance API. Anthropic marked the capability as a beta. A sensitivity label is a marking, such as Confidential, that a file carries.

**Who it covers.** The changelog lists the product as Claude and the account type as Enterprise, and it limits the beta to Enterprise organizations that are eligible.

**Which files it covers.** The Compliance API shows labels for four kinds of files: Word, Excel, PowerPoint, and PDF. The files in question are those that members of the organization upload, either to a chat or to a project.

**What administrators have to do.** According to Anthropic, no setup is involved on either side. In Claude there is nothing to turn on. In Purview there is nothing to set up, and the reason given is that each label comes from the uploaded file itself.

**Where a label can appear.** One place is the Activity Feed, where an upload is recorded as an event. Anthropic illustrates this with a spreadsheet labeled Confidential that someone adds to a project: the upload event for that spreadsheet can include the ID of the label. The wording is "can include", and what the event carries in that example is the label's ID.